`--access-token`, passed to `ant auth print-credentials` along with `--profile admin`, makes the Claude Platform `ant` CLI output the access token of the profile named `admin`. After an admin sign-in to a Claude Console organization, that token carries the `org:admin` scope. The command is also useful later: run it a second time, and it obtains a new token if the earlier one has expired.

```bash
ant auth print-credentials --profile admin --access-token
```

In the admin sign-in sequence, this output is captured by an `export` into the `ANTHROPIC_AUTH_TOKEN` environment variable.